**Q: Besides the Custom UI flag, which init settings does the Zoom plugin's Windows Custom UI example pass to the Meeting SDK?**

Three more fields are set on `InitParam`. The web domain is `https://zoom.us`, given as a wide string; the language is `LANGUAGE_English`; and logging is enabled by default. In the example, which ships with the Zoom plugin in Anthropic's knowledge-work-plugins repository, the initialization for the Zoom Meeting SDK on Windows consists of these lines:

```cpp
InitParam initParam;
initParam.strWebDomain = L"https://zoom.us";
initParam.emLanguageID = LANGUAGE_English;
initParam.enableLogByDefault = true;
initParam.obConfigOpts.optionalFeatures = ENABLE_CUSTOMIZED_UI_FLAG;

SDKError err = InitSDK(initParam);
```

Of these, the `ENABLE_CUSTOMIZED_UI_FLAG` assignment is the one the example marks as critical, since it selects Custom UI mode, in which the app draws the meeting in its own window.